# Runbook: writing accurate notifications for permission and access changes

A team posts a chat message whenever certain activities appear in the Claude Compliance API feed (`GET /v1/compliance/activities`). The wording of each message should claim no more than the activity type does.

**`org_cowork_act_without_asking_mode_enabled`.** Message: "Members can now let Claude act in Cowork without asking for approval." The reverse is `org_cowork_act_without_asking_mode_disabled`. The activity records what the organization allows members to do.

**`org_cowork_auto_mode_enabled`.** Message: "Members can now let Claude approve its own Cowork actions after a safety check." The reverse is `org_cowork_auto_mode_disabled`. Keep this text distinct from the previous one, because the "Auto" permission mode and "Act without asking" are two settings.

**`org_connector_domain_guard_updated`.** Message: "An Enterprise admin changed whether connectors are restricted to verified domains." One type covers the change, so the name does not say whether the restriction went on or off.

**`org_compliance_api_settings_updated`.** Message: "The organization's Compliance API settings were updated."

**`org_domain_sso_enforcement_updated`.** Message: "A verified domain's single sign-on requirement changed." The change is recorded per surface, so avoid wording that implies every surface.

**`org_domain_sso_routing_updated`.** Compare before posting. The activity lists the identity provider connections that the domain's users sign in through, before and after. The lists match when someone saved the routing without changing it. In that case, post "routing saved, no change" or skip the message. When the lists differ, post both.